**First agent project here. Once old tool output is cleared, does Claude also lose sight of which searches it already ran?**

Not with the default settings. Tool result clearing, the `clear_tool_uses_20250919` strategy in the Claude API's context editing beta (header `context-management-2025-06-27`), treats the two halves of a tool interaction separately. One half is the call that Claude made, with its parameters. The other half is the result that came back. By default only the results are cleared, and Claude's original tool calls stay visible in the context. The option behind this is `clear_tool_inputs`, which defaults to `false` and controls whether the call parameters are cleared together with the results. Leave it at `false` if you want the earlier search queries to remain in view after their results are gone.